Choosing where to host a tool server for a campground booking agent, a developer has two free hosts: one with only an IPv6 address and one with an IPv4 address at `10.2.0.15`. A sheet of outbound address ranges for the tunnel is on the desk too, and it seems as though it might settle the choice.

For MCP tunnels on Claude Platform (research preview), the IPv4 host is the one to pick. The connection from the tunnel's proxy to the upstream MCP server (the tool server) supports IPv4 only. `10.2.0.15` also falls in `10.0.0.0/8`, one of the private ranges that the proxy dials by default.

The outbound sheet has no bearing on this. The egress range in the tunnel's network requirements covers the connection from cloudflared to the tunnel edge, which is a different hop from proxy to upstream.